An MCP tunnel in Claude Enterprise carries requests from Anthropic into an organization's network, but it doesn't authenticate to the MCP servers there. A route, the path along which the tunnel's proxy forwards a request to a server, can be called on behalf of any member. An organization that wants only some members to use a particular MCP server has to restrict access on that server.